### `parentSettingsBehavior` needs an admin tier to matter

`parentSettingsBehavior`, the Claude Code managed setting that chooses between `"first-wins"` and `"merge"` for settings supplied by an embedding host such as the Agent SDK or an IDE extension, does nothing when no admin-deployed managed tier exists. In that case the host's settings apply as the only managed tier. They are still filtered before Claude Code applies them, so the absence of an admin tier doesn't remove the filter.